"Named, not run" is a status the Code Modernization plugin's `modernize-verify` command gives a business rule when only a skipped, pending or failing test names it. For a P0 business rule in that state, or one that no test names at all, the command requires that the test pinning the rule run and pass. The test is written or enabled, its result file is kept, and `modernize-verify` is run again. Merely adding a rule id such as `RULE-017`, or removing a skip marker, proves nothing without that passing run.